Readers should be told when text from the Claude Messages API is only partial. An application can add a line after the text, such as "[Response truncated due to max_tokens limit]" or "[Response truncated due to context window limit]", or it can instead keep generating from the point where the output ended. The choice of notice depends on the response's `stop_reason` field: the first wording goes with `max_tokens`, and the second with `model_context_window_exceeded`.